**Timeline: dates that govern Microsoft 365 connector write tools**

Claude's Microsoft 365 connector has two separate restrictions. A *default block* keeps a tool off. The *Always allow limit* stops Team and Enterprise users from letting Claude use a tool without asking; Free, Pro, Max and Ultra users can choose Always allow.

**September 2026.** The Teams write tools launched. In organizations that added the connector earlier, admins can set each one individually in Organization settings > Connectors within "Microsoft 365". Changing the connector's default restriction to No restriction doesn't enable a Teams write tool that is blocked by default.

**November 9, 2026.** The limit covers `outlook_send_mail`, `outlook_forward_mail`, `outlook_send_draft`, `outlook_create_event`, `outlook_update_event`, `outlook_delete_event`, `outlook_respond_to_event`, `outlook_set_vacation`, `teams_send_chat_message`, `teams_send_channel_message` and `teams_reply_channel_message`. It ends for a tool that an admin sets to Always allow on or after this date, and it doesn't apply to organizations that first added the connector after this date.

**Until at least December 9, 2026.** Organizations that used the connector before write tools or the Teams write tools launched have some write tools blocked by default. Admins can choose a setting for each in Organization settings > Connectors, and Always allow turns a tool on right away. For limited tools that an admin hasn't set to Always allow, users approve each use.

**On or after December 9, 2026.** The limit is removed. Limited tools an admin hasn't set, and default-blocked tools an admin hasn't changed, move to Always ask, unless the whole connector is set to Blocked.

**HIPAA exception.** Organizations that have enabled HIPAA are outside these changes to default blocks and limits. They receive no notice, and neither an admin's Always allow nor a first-time install ends the limit.